**Live meeting notes beside a screen-driving agent**

A sales assistant drives a CRM's screens with Claude and fills a side panel through a custom `write_note` tool. The developer had added the `fine-grained-tool-streaming-2025-05-14` beta header for that tool. After she adopted `computer_toolset_20260801`, the toolset through which Claude Sonnet 5.6 supports computer use, requests began failing with a 400 error.

That header returns a 400 error when combined with the toolset, so it has to be removed. The replacement is a per-tool setting: put `eager_input_streaming: true` on each user-defined tool that needs it. In Python, where `note_tool` is the existing `write_note` definition:

```python
note_tool = {**note_tool, "eager_input_streaming": True}
```

The setting belongs on tools that the developer defines, and only on those that need it. Her other custom tools can stay as they are.